**The November 20, 2026 Claude changelog entry**

A gradual beta rollout to Team and Enterprise plans was the news in Anthropic's Claude changelog on November 20, 2026. Organizations on those plans did not receive the feature already running, because an Owner or Primary Owner has to enable it for the organization first. The feature in question is computer use, which lets Claude operate desktop apps that members have approved.